**Q: My Cowork plugin supposedly came with commands. Where are they?**

Type `/` in Claude Cowork, and you will see the slash commands that your plugin installed. A plugin is a package of skills, connectors, and slash commands for a role, and the guided setup installs one matched to the role you pick. If you have not gone through that setup yet, type `/setup-claude` in a new conversation and press enter to choose your role, install the plugin, and connect the tools it uses. After that, typing `/` is how you find the commands it added.